`AsyncAnthropic(base_url=..., auth_token=...)` is the client that the anthropics/commerce-agents deployment guide passes to `ShoppingAgent` to route it through an in-house gateway. The `base_url` holds the gateway's address and `auth_token` holds the token. One condition applies: the gateway must serve `/v1/messages` with SSE streaming.

```python
from pathlib import Path

from anthropic import AsyncAnthropic
from shopping_agent_runtime import ShoppingAgent

common = dict(backend=your_backend, skills_dir=Path("shopping-agent/skills"))

agent = ShoppingAgent(
    **common,
    client=AsyncAnthropic(base_url="https://llm-gateway.internal.example", auth_token="your-token"),
)
```